**Is it right that the Dovetail plugin for Claude is just one search tool over a workspace?**

No. Workspace search is one of nine tools that the Dovetail plugin provides, according to its listing on the Claude marketplace. Dovetail is a plugin that connects a user's customer intelligence to Claude, and the full set of tools is:

```
get_project_highlights
get_project_insight
get_insight_content
list_project_insights
get_data_content
get_project_data
list_project_data
get_dovetail_projects
search_workspace
```

By name, six of the tools begin with `get_`, two begin with `list_` (list_project_insights and list_project_data), and only search_workspace begins with `search_`. Three of the names mention insights, three mention data, and the remaining three are get_project_highlights, get_dovetail_projects and search_workspace.